The 1-hour limit in self-hosted Claude Managed Agents stops a sandbox on Kubernetes or Docker Compose after about 1 hour, even in the middle of a turn. No setting changes it. The turn carries on in a new sandbox, which usually starts within about 2 minutes on Docker Compose and 6 minutes on Kubernetes. Your client receives no event for the switch.